# Troubleshooting: a batch result has `stop_reason: "pause_turn"`

**Applies to:** Message Batches API requests on Claude Platform that use server tools such as web search or code execution.

## Symptom

The batch has finished processing, yet one result's message has `stop_reason: "pause_turn"`.

## Meaning

Server tools run in a server-side agentic loop, and `pause_turn` signals that the loop returned before the turn completed. The content in that result is paused work, which can be continued.

Pauses occur in batches even though the batch loop has more room. With no connection to hold open, a batch request can run more loop iterations per turn than a synchronous Messages API request before it pauses. That allowance does not guarantee that every turn completes.

## Fix

The steps depend on whether the original request enabled Resumable Messages, a beta feature.

| Original request | Where to continue | What to send |
| --- | --- | --- |
| Resumable Messages not enabled | A follow-up request, either batch or synchronous | The paused assistant content, following the `pause_turn` continuation pattern |
| Resumable Messages (beta) enabled | A later batch | The paused content plus the result's resumption token |

For the Resumable Messages case, act promptly, since the resumption token can expire soon after the batch ends. A paused turn there can arrive with the result type `succeeded`, so the result type alone does not show whether the turn is finished.

## Prevention

Inspect each result's `stop_reason` as you read the batch output. Use the `custom_id` on the result to find the request that it belongs to, because batch results can be returned in any order.